**`JSONOutputFormat` versus `JsonOutputFormat`**

Both names denote the JSON output format for Claude structured outputs, the wrapper around a schema that the response must follow. `JSONOutputFormat`, with four leading capitals, is the Claude PHP SDK class and is created through `with(schema: ...)`. `JsonOutputFormat` is the Claude Rust SDK spelling and is created through `new(...)`. A raw-schema request in the Claude Ruby SDK can skip a class and use a plain hash with `type: "json_schema"`.

```php
JSONOutputFormat::with(schema: $schema)
```

```rust
JsonOutputFormat::new(schema)
```

```ruby
{ type: "json_schema", schema: schema }
```